While tuning cache costs for a help-center article-refresh agent on Claude Opus 5.6, a developer searches her outgoing requests for the text that tells Claude how many tokens are left. She wants to know whether it counts as reusable prompt content, but her code never sends it.

That text is the budget-countdown marker of a task budget, a beta Messages API feature enabled with `output_config.task_budget` and the `task-budgets-2026-03-13` header. The marker shows the tokens remaining in the current agentic loop. The server injects it on each request, so for prompt caching, which reuses prompt prefixes across requests, the marker does not match from one request to the next.

What she controls is the budget value. Setting it once on the initial request and letting Claude regulate itself against the server-side countdown preserves caching, whereas decrementing `task_budget.remaining` on each request invalidates any cache prefix containing it.